Two companies identify a deal when a user asks for an accretion/dilution merger model in Anthropic's Investment Banking plugin: the buyer and the company it is buying. The user names the buyer first, then writes the word "acquiring", then names the company being purchased. This pattern comes from the argument hint "[acquirer] acquiring [target]" of the `/merger-model` command in the GitHub repository anthropics/financial-services, so an invocation takes this shape:

```
/merger-model [acquirer] acquiring [target]
```